A backend developer has two unrelated questions. One is about how to submit a change to the Zoom Developer Platform Agent Skills; the other is about how a Zoom feature is meant to work. He would rather not post both in the wrong place. The Zoom plugin's contributing guide, in the anthropics/knowledge-work-plugins repository, sends them to different venues. Questions about contributing go in a GitHub issue, and the guide asks people to check existing issues before creating new ones. Zoom-specific questions, along with feedback and improvement requests for the agent skills, go to the Zoom Developer Forum at devforum.zoom.us. So he searches the open issues first, files a new one about the submission process only if nothing matches, and takes the feature question to the forum.